An operations engineer wants deployment announcements in Zoom to carry a title, a subtitle, a status line, the branch and commit laid out neatly, and two buttons underneath. She needs to know how to arrange all of that in one message.

The Chatbot API example in the Zoom plugin's Team Chat skill (a partner-built plugin in Anthropic's knowledge-work-plugins repository) puts it in the `content` object. `head` has a `text` title and a `sub_head` holding its own `text`. `body` is an array of typed components: `message` for plain text, `fields` for key-value pairs, and `actions` for buttons, each button having `text`, `value` and `style`.

```javascript
content: {
  head: {
    text: 'Build Notification',
    sub_head: { text: 'CI/CD Pipeline' }
  },
  body: [
    { type: 'message', text: 'Deployment successful!' },
    {
      type: 'fields',
      items: [
        { key: 'Branch', value: 'main' },
        { key: 'Commit', value: 'abc123' }
      ]
    },
    {
      type: 'actions',
      items: [
        { text: 'View Logs', value: 'view_logs', style: 'Primary' },
        { text: 'Dismiss', value: 'dismiss', style: 'Default' }
      ]
    }
  ]
}
```